"Hosted on Azure" is the hosting option for Claude in Microsoft Foundry in which an Anthropic-operated service runs on Azure infrastructure. It is the recommended option for most workloads. Two deployment types work with it, Global Standard and US Data Zone Standard. Its model selection is partial: some Opus, Sonnet and Haiku models are offered, not every Claude model that Microsoft Foundry carries.